Anthropic's Pitch Agent plugin, in the anthropics/financial-services GitHub repository, includes a pitch-deck skill whose formatting standards set minimum sizing principles for three kinds of PowerPoint slide visuals. Charts should occupy a substantial portion of their designated area. Tables have a stricter target and should fill the designated section width completely. Images should be sized appropriately for their context and should never be thumbnail-sized.